**Cowork already does the work when I give it a goal. What do plugins add on top of that?**

Anthropic's README for the anthropics/knowledge-work-plugins repository presents plugins as the step beyond setting a goal in Claude Cowork. With a plugin you can tell Claude four kinds of things: how you like work done, which tools and data to pull from, how to handle critical workflows, and what slash commands to expose. Slash commands are explicit actions you trigger, such as `/sales:call-prep`. The purpose, according to the README, is that your team gets better and more consistent outcomes.